**What a first launch of the MCP Inspector web client can connect to**

When no catalog file exists yet, the web backend of the MCP (Model Context Protocol) Inspector creates one with three servers already listed under `mcpServers`, so there is something to connect to right away:

- A stdio server run as `npx -y @modelcontextprotocol/server-filesystem /tmp`, named `filesystem-server-default`.
- A stdio server run as `npx -y @modelcontextprotocol/server-everything`, named `everything-server-default`.
- A `streamable-http` server at `https://example-server.modelcontextprotocol.io/mcp`, named `example-server-default`.

These samples come from the web backend only; the CLI and TUI seed an empty catalog.